WIF administration is the part of Claude Platform organization management concerned with three kinds of object. They are federation issuers, federation rules and service accounts. How to manage each kind is described at `https://platform.claude.com/docs/en/manage-claude/wif-admin-api.md`, a page listed with the rest of the Admin API documentation under the title WIF Admin.